Say your live OAuth app's homepage and redirect URIs are all on `example.com`, and you want the browser to return to `example.org` after sign-in. The added URI has to be on a domain proven in the Claude Console, the homepage has to be as well, and saving starts a review by Anthropic. Sign in with Claude (beta) applies this rule to a non-local redirect URI on any other domain.